Claude Haiku 4.5 costs $1 / MTok for base input and $5 / MTok for output on the Claude API, where MTok means one million tokens and prices are in USD. Writing a prompt prefix to the 5-minute prompt cache costs $1.25 / MTok, and writing one to the 1-hour cache costs $2 / MTok. Cache hits and refreshes, meaning reads of a cached prefix, cost $0.10 / MTok.